With fifteen minutes between meetings, a medicinal chemist wants to talk through a research decision but has nothing written up. She asks how much she has to prepare first.

A sentence or two is enough for the scientific-problem-selection skill, part of the bio-research plugin in Anthropic's anthropics/knowledge-work-plugins repository. It has three entry points: pitching an idea, troubleshooting a problem and asking a strategic question. All three follow one pattern.

First, Claude asks for a short version (1-2 sentences) of the idea, problem or question. Second, it returns a summary of no more than one paragraph that rephrases what she said, which shows her whether it has understood. Third, it asks, "Now give me a bit more detail," and the answers may be brief. Last, it guides her through the relevant numbered skills of the framework, such as Risk Assessment for a new idea.